**Q: I'm new to running Claude through Microsoft Foundry. I have a Foundry resource, but what address do I send my chat requests to?**

Send a POST request to the Claude Messages API endpoint on your Foundry resource:

```
https://$ANTHROPIC_FOUNDRY_RESOURCE.services.ai.azure.com/anthropic/v1/messages
```

The URL has two parts. The host is a subdomain of `services.ai.azure.com`, and that subdomain is your Foundry resource, written here as the shell variable `$ANTHROPIC_FOUNDRY_RESOURCE`. The path is `/anthropic/v1/messages`, which is the Messages API path `/v1/messages` with `/anthropic` in front of it. The Messages API takes a structured list of input messages and returns the next message in the conversation, so your JSON body with `model`, `max_tokens` and `messages` goes to this address.